An operations engineer at a tutoring company wants her Node service to run some code whenever a particular thing happens in Zoom. In Zoom's Rivet JavaScript package, `@zoom/rivet`, this is event subscription, and the Rivet Reference Map in the partner-built Zoom plugin (anthropics/knowledge-work-plugins) gives its shape:

```js
client.webEventConsumer.event(eventName, handler)
```

The call goes through the `webEventConsumer` property of the client and uses its `event` method. She passes two arguments in order: `eventName`, which names the event to subscribe to, and `handler`, the code that handles it. The map lists this pattern among Rivet's key API shapes, next to event shortcuts such as `onSlashCommand` and the endpoint wrappers under `client.endpoints`. For more detail, the map points to the JavaScript docs at https://developers.zoom.us/docs/rivet/javascript/.